How long is the prompt, and how fast was the response served? Those two questions decide which prices to use for some Claude API requests. On Claude Haiku 5.5, measure each request's prompt with its cache reads and cache writes included, then apply the rates for that length, as set by long context pricing. For the speed question, look at `usage.speed`: when it equals `"fast"`, switch to the fast mode rates.